**Our Python app is still on the 0.x `anthropic` package. Can Claude Code do the move to 1.x for me, or is it all by hand?**

Claude Code has a command for this. Version 2.1.239, released August 21, 2026, added `/claude-api upgrade`, which migrates Python projects from `anthropic` 0.x to 1.x. Run it in a Claude Code session on that project:

```
/claude-api upgrade
```

The same release updated the Python reference in the `claude-api` skill for 1.x. One difference it called out concerns timeouts: 1.x code uses `anthropic.Timeout`, not `httpx.Timeout`, so check any place where your app sets a timeout. Run `claude --version` to see which Claude Code version you have installed.